Follow-up of a serious adverse event continues until it resolves satisfactorily, until the site investigator deems it chronic, or until the participant is stable. The Data Coordinating Center or study sponsor may request other supporting documentation, which should be supplied as soon as possible. This wording is from Example 1, for drug or biologic protocols; Example 2 is the alternative for device protocols. Both are customizable guides in Section 8.3.6 of the FDA clinical protocol template in Anthropic's clinical-trial-protocol skill.